**How to make, trim and test a skill in Claude**

A skill is a folder of written instructions that Claude opens when a job calls for it. This procedure builds a deliberately simple one, whose single rule makes success easy to see.

1. Ask for the skill in a chat. Claude may save it right away, which is fine, because later steps change it.

   > I want you to make a skill where every time I ask you to describe a dog, you write a description where every word starts with the letter A.

2. In the same chat, ask to read what Claude wrote. The instructions are a plain text file in the Markdown format.

   > Show me the markdown instructions you wrote as they would appear if I opened the file. My goal is to understand the anatomy of a skill.

3. Question the draft. Aim to keep only what a colleague would need to do the job.

   > Is all of this really necessary? What if we only kept the first rule and nothing else?

4. Have Claude save the shorter version. If it saved a skill in step 1, it should replace that one. If Claude can't save skills for you, ask it for a step-by-step guide.

   > Great, create the skill.

5. Open a new chat, so that Claude can't see the earlier conversation and only the skill carries over. If memory is on, turn it off for this chat only, before sending anything.

6. Send the triggering request.

   > Describe a dog.

The skill worked if every word of the description begins with A.